Guaranteed deletion of uploaded data is not something the Claude Files API's expiry feature provides. A file can be given a lifetime at upload, yet a data-handling plan should not assume that reaching the end of it guarantees removal. This caution applies to Java code calling `client.files().upload(...)` in Anthropic SDK 2.56.0 or later without a beta header, where the lifetime comes from the `expiresInSeconds` builder method.